A travel booking agent makes many Claude API calls per itinerary, resending the growing conversation each time, and its input bill is higher than the developer expected. The token counts in each response's `usage` show whether prompt caching is doing its job. Prompt caching lets repeated context at the start of a request, the prefix, bill at the model's cache-read price.

In an agent loop, most input tokens should be cache reads. The developer can log three fields for every request: `cache_read_input_tokens`, `input_tokens` and `cache_creation_input_tokens`. If the first is small next to the sum of the other two, the loop is mostly paying for uncached input or cache writes. Two things then need checking: that caching is engaged on these requests, and that the prefix stays the same from one request to the next.